A minimum gap of one day separates the moment an encrypted object is deleted from a customer's Google Cloud Storage bucket and the moment it's gone for good. The gap is "at least a day", which is a lower limit and not an exact time. It applies to Sealed Safety Data (prompts, responses, and model reasoning in Anthropic's encrypted format) under Enterprise Frontier Safeguards (EFS, in beta). The bucket's lifecycle rules delete an object after it's 28 days old, and the later, distinct step is permanent removal.